A lawyer in private practice, working solo or at a small or large firm, handles many clients and matters, and context from one must not leak into another. Anthropic's claude-for-legal repository on GitHub addresses this in its Privacy Counsel Plugin (privacy-legal) by giving each client or engagement its own workspace. The tool that creates, lists, switches, closes and detaches those workspaces is a skill named `matter-workspace`, which calls itself a thin file-management layer.